An EFS workspace is one configured for Enterprise Frontier Safeguards, Anthropic's beta form of Zero Data Retention for eligible organizations, and it must never receive protected health information (PHI). EFS is not a HIPAA-eligible service, and a Business Associate Agreement (BAA) with Anthropic does not extend to it. A related limit applies at sign-up on Claude Platform: accepting the EFS terms opens access only for organizations that don't process PHI, and having a BAA makes no difference to that rule.